**Before digging into a broken per-project spend report, is there anything basic to check?**

*My per-project cost report for our Claude organization is misbehaving. I call it through the SDK, and a teammate uses the `ant` CLI. Where do we start?*

Start with versions. Reporting by project and project tag in the Usage and Cost Analytics API is a beta feature, and its beta header is `analytics-usage-cost-2026-08-24`. Anyone who reaches these reports through an SDK or the `ant` command-line tool should confirm that the latest release is installed before investigating further. That applies to both of you. After updating, run the request again, then look at whether the symptom is a `400` error or rows that look wrong, since those have separate causes.